**Linked billing relies on the operator to assign charges correctly**

Linked billing, the beta Claude Platform OAuth feature that charges Claude API requests to a customer's organization, covers only usage that the customer directs. That means Claude usage caused by the customer and their users inside your product. Your testing, your evaluations, and work that you do for other customers are your own usage and stay off that customer's bill. Since the Claude API has no way to verify which category a request falls into, the responsibility sits with you as the app's operator.